**Q: My SSH session in Claude Desktop on 3P was fine yesterday, and now messages fail. I signed in to AWS on the server itself. Doesn't the app refresh that?**

No. In an SSH remote session in Claude Desktop on third-party (3P) 20.12914.0 or later, Claude Code on a Linux or macOS host can use an AWS or Google sign-in kept on that host, but Claude Desktop can't renew it. Once the sign-in expires, messages fail until you sign in on the host again.

If the sign-in hasn't expired, check the network. The host must reach the hosts that the sign-in uses, in addition to your inference endpoint.